Six tools make up the published tool list of one advisor-focused plugin in the Claude marketplace. Two have names built on "search": `blackdiamond_search_help_documentation` and `blackdiamond_search_tools`. Two more are built on "get": `blackdiamond_get_navigation_links` and `blackdiamond_get_user_context`. The remaining pair are `blackdiamond_ask_data_warehouse` and `blackdiamond_invoke_tool`. These tools belong to the Black Diamond plugin, which connects Claude to client, portfolio, and performance data in Black Diamond.